`video-dimension-change` in the Zoom Video SDK for Web fires when received video dimensions change, and it passes `width`, `height` and `type: 'received'`. A related event, `video-detailed-data-change`, fires when video quality details change. Its payload always has `userId`, while `width`, `height`, `fps` and `quality` (of type `VideoQuality`) are optional.

```typescript
client.on('video-dimension-change', (payload: {
  width: number;
  height: number;
  type: 'received';
}) => {});

client.on('video-detailed-data-change', (payload: {
  userId: number;
  width?: number;
  height?: number;
  fps?: number;
  quality?: VideoQuality;
}) => {});
```